**Removing threads from a list of agents that can still take input**

An application that tracks which agents in a Claude Managed Agents (beta) session can still accept input should keep idle threads on its list, since those are waiting for input. A thread comes off the list once it accepts nothing more. That happens, for instance, after archiving, after an unrecoverable error, or at the close of an advisor thread's consultation. The event that marks this final state is `session.thread_status_terminated`.